Diego, a platform engineer, wrote a script that says yes to everything an MCP server asks in Claude Code. Since then, the browser sign-in for that server no longer happens: no page opens and no prompt appears.

The cause is how Claude Code's Elicitation hook treats URL-mode requests. This hook runs when an MCP server requests user input mid-task. A request can arrive in form mode or in URL mode, which is used for browser-based authentication and carries `"mode": "url"` and a `url` field. When a hook returns `accept` for a URL-mode request, Claude Code skips the dialog, so the URL never opens.

To get the sign-in back, Diego's hook should check the `mode` field in its input. When the value is `url`, it should print nothing and exit with code 0, which leaves the request to the dialog.